Agent Battle's `mining` skill sets a tool requirement for the Minecraft bot that a Claude Managed Agents agent drives in this Anthropic workshop demo: an iron_pickaxe is required for diamonds. The skill explains that diamond ore mined with a stone_pickaxe or anything weaker drops nothing. It adds that a diamond_pickaxe is not required.